"If my admins start asking an AI to change assignments, whose rules apply?" A sales director raised that question before letting his team manage lead distribution through a chat assistant. His company had already defined its rules and user permissions in LeanData and wanted them to keep applying.

The Claude marketplace listing for the LeanData MCP, the plugin that connects Claude to LeanData Orchestration and Scheduling, states how the work is divided: "Claude does the reasoning, and LeanData enforces your rules and permissions throughout."

By that account, the two sides have separate jobs. When an admin types a request such as "Remove Sam from every round robin pool he's in," Claude reasons about what is being asked. LeanData remains the party that enforces the organization's rules and permissions, and the listing says it does so throughout.